**Claude Code usage jumped. Where do I see what's eating it?**

Run `/usage` in the session; it's the first place to look. On Pro, Max, Ultra, Team, and Enterprise plans, it breaks your usage down by skill, subagent, plugin, and MCP server, so you can tell which of them is responsible.

The command also flags costly patterns once one of them passes 10% of your usage. Examples are long context and frequent prompt cache misses. The prompt cache is what discounts re-reading old context while it's warm, and that re-reading is full price after the cache expires. Depending on what `/usage` shows, the usual fixes include `/clear` between unrelated tasks and `/compact` with a focus.